**Q: I've built on connectors before. How does the alts-brief skill in Anthropic's Claude for Financial Advisors plugin know what the iCapital tools are called? Is there a naming pattern it relies on?**

A: It relies on none. The skill tells Claude not to guess a tool-name prefix such as `mcp__icapital__*`, because real connector tool names use opaque, unpredictable prefixes. Claude is instead told to take the names from its own tool list, or, when a platform's tools aren't in that list, from a `ToolSearch` by the platform's own name. The names that come back are handed to the read, which is the dispatched task that pulls that platform's data for the brief.